A nightly job that Mateo maintains suddenly lost access to its environment. The environment still exists and his code has not changed, so he suspects that someone switched off the key he had generated in the Claude Console.

He can confirm this in the Compliance API activity feed. The `environment_token_revoked` activity records that an environment access token, which the Claude Console calls an environment key, was revoked.

```
GET /v1/compliance/activities?activity_types[]=environment_token_revoked
```

Two fields identify what was affected: `environment_id` is the tagged ID of the environment that the token granted access to, and `token_id` is the tagged ID of the revoked token. Mateo looks for a record with his environment's ID, then reads `actor` and the optional `created_at` to see who revoked it and when. The revocation record has no `token_name` field; that optional name appears on `environment_token_minted`.